**Which credential does what in Sentry autofix**

The Sentry autofix quickstart in `anthropics/claude-quickstarts` involves two Sentry OAuth grants and one GitHub token, each with a distinct job.

| Credential | Origin or location | Serves |
|---|---|---|
| Sentry plugin grant | Claude Code's plugin credential | The setup conversation |
| Sentry vault grant | Saved to the vault by `npm run sentry-login` | Sessions that webhooks start |
| GitHub token | `GITHUB_TOKEN` in `.env` | The one repository being fixed |

**The vault grant** reaches a Claude Managed Agents session through `sessions.create`, which attaches the `mcp_oauth` credential via `vault_ids`. The same call mounts the repository as a `github_repository` resource, sets a dollar budget, carries the kickoff message in `initial_events` and records `metadata.sentry_short_id` for deduplication.

**The plugin grant** stays where it is. The project's CLAUDE.md forbids Claude from inspecting or copying Claude Code's credential storage, and from writing a Sentry API token into `.env`, a shell variable or the agent prompt.

**The GitHub token** is fine-grained and limited to a single repository, with read and write on Contents and Pull requests. Workflows has no access, which makes GitHub refuse pushes that add or change workflow files. One exposure remains: CI triggered on every pushed branch runs the agent's branch ahead of review, so secrets need to stay out of reach of such workflows.

Opening the pull request is the host's job. The agent emits an `agent.custom_tool_use` event for `open_pull_request` with `branch`, `title` and `body`. Using the host token, a repository and base that the host picks, and a "Fixes <short-id>" line that the host writes, the host calls the GitHub REST API and answers with a `user.custom_tool_result` holding either the URL or an error.